**Q: Which values does the MCP Inspector actually count as secrets?**

MCP Inspector v2 puts these in its secret store instead of its config files:

- OAuth tokens it acquires (access, refresh and ID tokens), subject to the `MCP_INSPECTOR_PERSIST_TOKENS` setting
- identity provider (IdP) session tokens from enterprise-managed authorization
- the OAuth client secret for each server
- the enterprise IdP client secret
- client secrets obtained through dynamic registration, along with their registration access tokens
- the `env:` values of every stdio server

Note what is missing from that list: `headers` are not secrets. They are written to `mcp.json` unchanged, including any credential they carry.